Can a client watch the grader think in Claude Managed Agents (beta)? It cannot, since grader reasoning stays hidden while an iteration of an outcome (a task defined with a rubric through `user.define_outcome`) is being scored. What the session's event stream offers during that stretch is a sign of activity tagged with the `outcome_id`, enough to drive a "still grading" indicator. That heartbeat has the type `span.outcome_evaluation_ongoing`.